**Q: Is there anything custom-role connector permissions don't reach? We're considering running Claude Cowork on a third-party platform, and some staff run their own local connectors.**

Both of those fall outside the scope. On Claude Enterprise plans, the connector permissions you set on custom roles govern only the connectors your organization has added under Organization settings > Connectors. They don't govern connectors that a member runs locally on their own machine. They also don't govern Claude Cowork when it's deployed on a third-party platform. For a third-party Cowork deployment, use MDM instead of role-based connector permissions to control access.